To find out whether a streamed Claude response ran into an error, Go code makes one check after it finishes looping over the events. In the Anthropic Go SDK, that check follows the closing brace of the `for stream.Next()` loop on a stream from `client.Messages.NewStreaming`, and the method it calls is `stream.Err()`.

```go
stream := client.Messages.NewStreaming(ctx, params)
defer stream.Close()
for stream.Next() {
    event := stream.Current()
    _ = event
}
// The loop is over, so check for a stream error.
if err := stream.Err(); err != nil { log.Fatal(err) }
```